Before a weekly meeting, a sales manager copies campaign numbers and prospect replies into a chat so that Claude can comment on them. The copying is slow, and he would like Claude to look at the data itself.

His team uses La Growth Machine (LGM), a multichannel sales outreach platform, and the La Growth Machine extension for Claude removes the copying step. According to its marketplace listing, the extension gives Claude direct access to the user's LGM data. With that access, Claude can list campaigns, analyze performance, explore leads, read conversations and save AI-generated preferences. The manager can therefore ask Claude which campaigns exist, how they are performing and what leads have written back, and Claude draws on his LGM account for the answers.